Pushed authorization requests change how Step 1 of Sign in with Claude (in beta on Claude Platform) delivers its parameters. Normally the client ID, redirect URI, scopes, `state`, `nonce` and code challenge sit in the query string of the URL that the browser is redirected to. A pushed request keeps the URL's values out of the browser. The cost is an additional request made by your back end.